# The longest upgrade path: from Claude Opus 4.1 to Claude Fable 5.2

Anthropic groups the extra migration work for older Opus models into four nested ranges: 4.7, 4.6, 4.5 and 4.1 "or earlier". A model belongs to every range that includes it. Messages API code on Claude Opus 4.1 therefore collects all four, whereas code on Claude Opus 4.7 collects one.

The widest range, 4.7 or earlier, has two items. Any context-window beta header is removed. Code that rewrites the conversation history to change instructions switches to a mid-conversation system message.

The narrowest range, 4.1 or earlier, concentrates on tools. The text editor, code execution and computer use tools move to their latest versions. The text editor takes the name `str_replace_based_edit_tool`, and code built on its `undo_edit` command is deleted. The agent loop gains branches for two stop reasons, `refusal` and `model_context_window_exceeded`. Where it compares a tool call's string parameters exactly, it has to allow for trailing newlines.

Beta headers show how the ranges accumulate. A Claude Opus 4.1 application drops these two because of its own range:

```text
token-efficient-tools-2025-02-19
output-128k-2025-02-19
```

It drops these three because it also falls under 4.5 or earlier:

```text
effort-2025-11-24
interleaved-thinking-2025-05-14
fine-grained-tool-streaming-2025-05-14
```

Removing the last header has a follow-up: fine-grained streaming is turned on individually for each user-defined tool that needs it. The remaining 4.5 and 4.6 items, covering prefills, output format, sampling parameters and token counts, apply to this application as well.